**The gaps between retried Claude requests in my Java logs are inconsistent, sometimes brief and sometimes longer. Who picks the wait?**

The response picks it when it can, and the SDK picks it otherwise. Between attempts, the Anthropic Java SDK waits for as long as the `retry-after` response header says. When there's no such header to follow, it uses a short exponential backoff, meaning a delay that grows from one attempt to the next. Those two sources of timing explain why the gaps differ across your log lines.

By default you'll see at most two such pauses per request, because the SDK retries up to two times, for three attempts in all. If the request still fails with an error response, catch `AnthropicServiceException` and call `e.headers().values("retry-after")` to read that header's values as a list.